**Your savings may differ from the reported ones**

A team that shows its Claude agent the elapsed time may not land within the 7% to 47% time reduction Anthropic reported, and a team enabling prompt caching may see a different multiple than a benchmark did. The way to know is to run the lever on the team's real tasks and compare. The reported numbers for Claude Platform cost levers are Anthropic-internal results, offered as directional evidence with no guarantee.